"Temporary DNS failure" is the delivery error for a Claude API OpenTelemetry destination whose hostname lookup failed, for instance because the DNS server answered with an error. Its neighbor, "Invalid address", likely means something else: the endpoint's hostname either doesn't exist or doesn't resolve to a public IP address. The API retries deliveries after both errors, a limited number of times.